If $80 USD of Claude API calls are paid entirely from the credits included with a Claude Max plan, that $80 USD is still recorded against a limit. Usage funded by Max, Ultra, or Team plan credits is treated as spend, because the credits leave the workings of Claude Platform rate limits and spend limits untouched. The limit it counts toward is the Claude Console organization's monthly spend cap, which resets on the first of each calendar month.